**Worked example: four requests at a hair salon using Beauty Salon CRM by MakeBox**

Consider a hair salon that has added Beauty Salon CRM by MakeBox, a Claude marketplace plugin for running a salon's client system from the chat. Four requests come up during one day, and each matches a named component of the plugin.

In the morning the owner asks what is on today and whether one client's visit can go to a later slot. This is work for salon-bookings, which shows a day or week by stylist and finds free times. It books, moves or cancels a visit after approval, so the change to the client's visit waits for that approval.

At midday the owner asks who did not show up. The salon-no-shows component lists the clients who missed a visit and notes who came and who did not. It also writes a friendly message with a new time, and it can confirm tomorrow's visits.

Later a client writes that her scalp is itching after a color appointment. The client-had-a-reaction component is the one built for this message. It handles clients who write about burning, itching, swelling, a rash, blisters, sore eyes or trouble breathing after a color, bleach, lash, nail, wax or other salon service.

Before closing, the owner asks which clients are due. The bring-clients-back component finds people who are due for their next visit or have not been in for a long time, and writes a short message for each one. Those messages go out only after approval.